**Q: I'm building a dashboard for how much a Managed Agents session has used so far. I assume the usage object always comes with every field filled in?**

Don't count on that, because every field is optional. The object is `BetaManagedAgentsSessionUsageSnapshot` in the beta Claude Managed Agents API, a point-in-time snapshot of a session's cumulative usage. It has seven fields:

- `active_seconds`
- `cache_creation`
- `cache_read_input_tokens`
- `input_tokens`
- `list_cost`
- `output_tokens`
- `server_tool_use`

Your dashboard code should handle any of them being absent. Keep in mind as well that the figures are cumulative for the session as of the moment of the snapshot.